**Claude for Android: when Claude doesn't offer to use your apps**

Claude for Android can draft messages, create calendar events and set timers through the phone's own apps, and it normally offers this with a card or prompt in the conversation. If that offer doesn't come, there are three things to try. Confirm that the latest version of Claude for Android is installed. Make the request more specific about wanting to send a message, create an event or set a timer. Then restart Claude for Android and ask again.